Everything at a verified industrial-controls security lab is provisioned through AWS, so an engineer drafted the deployment for a new sensor-anomaly explainer on Claude Platform on AWS with a Mythos model. She could not find one to select.

Claude Mythos 5.1 is not offered on Claude Platform on AWS, and Claude Mythos 5.2 is not listed for it either. Claude Mythos 5.2 (`claude-mythos-5-2`), open only to organizations verified through Anthropic's verification programs, is available on the Claude API and on Claude Models on Google Cloud (Anthropic managed). Any other platform should be confirmed on the model's docs page before it goes into a design.

The lab can call `claude-mythos-5-2` through either of those two platforms. Claude Fable 5.2 is the same model and is open to all customers, so it is another candidate once its availability on the chosen platform is checked.